Why does a sports league's admin panel still show Cowork cloud sessions as active weeks after they were archived? The panel refreshes its Claude Enterprise data by asking only for sessions with recent activity.

In the Compliance API, `updated_at` on a remote session tracks the latest transcript activity. A status change doesn't advance it, and neither does a deletion, so a poll with `order_by=updated_at` reports neither. In rare cases, an activity time is recorded late or not at all, and the poll misses that activity without any error.

The fix is to also list every session in the default order from time to time, using `GET /v1/compliance/apps/sessions/remote` without `order_by=updated_at`. That listing includes each session's `status`, and deleted sessions are never returned. Fetching a transcript from the messages endpoint doesn't depend on the recorded activity time.